**Q: Sometimes the first block in a Claude Sonnet 5.5 response is a `thinking` block with nothing in it. Did the response get corrupted?**

Nothing is broken. With adaptive thinking, Claude Sonnet 5.5 can open a response with a `thinking` block, and under the default `display: "omitted"` that block's `thinking` field is empty.

Switching to `thinking: {"type": "between_tools"}`, the setting without up-front thinking, doesn't guarantee text in first position either. There, a response can begin with a progress-update `thinking` block, which comes from a note the model wrote about its work between tool calls.

The fix is the same for both settings: go through the content blocks, check each one's type, and take the reply from the `text` blocks. Never assume that the first content block is text.